**Anthropic still mounts my GitHub repo and handles the sandbox lifecycle when I self-host, right? I just supply the hardware?**

No, you supply more than hardware. With a self-hosted sandbox in Claude Managed Agents (beta), file mounting, GitHub repository mounting, and the sandbox lifecycle are all managed by you. Anthropic manages them only in a cloud environment.

You also operate the hosts for your worker, the program that executes the agent's tool calls. That covers hardening the hosts, setting their network limits, and looking after the environment key that the worker authenticates with. Your own network policy determines what the sandbox can reach.

On Claude Platform on AWS and Claude Models on Google Cloud (Anthropic managed), the worker uses the platform's credentials instead of an environment key.